**Q: Which Zoom Video SDK for Web event tells my app that the host wants me to unmute, and does it say why?**

The event is `host-ask-unmute-audio`, and it fires when the host asks the local user to unmute. Its payload has one field, `reason`, with three possible values: `'Unmute'`, `'Spotlight'` and `'Allow to talk'`. Match those strings exactly, including the capital letters and the spaces in `'Allow to talk'`. The events reference in the partner-built Zoom plugin, part of Anthropic's knowledge-work-plugins repository on GitHub, lists it among the audio events with this signature:

```typescript
client.on('host-ask-unmute-audio', (payload: {
  reason: 'Unmute' | 'Spotlight' | 'Allow to talk';
}) => {});
```